While debugging a colleague's machine, Noor wants to inspect the cache files that a Claude Code plugin has stored. She looks for a folder called `my-plugin@my-marketplace` under `~/.claude/plugins/data/` and finds none by that name.

The folder name is a cleaned-up form of the plugin identifier. A Claude Code plugin's data directory, the update-surviving location that `${CLAUDE_PLUGIN_DATA}` resolves to, is `~/.claude/plugins/data/<id>/`. To form `<id>`, every character of the identifier other than letters, digits, `_` and `-` is replaced by `-`. The `@` is such a character, so `my-plugin@my-marketplace` becomes `my-plugin-my-marketplace`, and Noor should look here:

```
~/.claude/plugins/data/my-plugin-my-marketplace/
```

The directory is created when first referenced, so it can be absent for a plugin that hasn't referred to it yet.